# Audit checklist: existing setups that v18.57950 of Claude Desktop treated differently

Some changes in Claude Desktop v18.57950.1 (2026-12-08) and v18.57950.2 (2026-12-09) affected things that were already saved. Items marked 3P apply to third-party deployments.

- [ ] **Private marketplaces marked automatic (3P, v18.57950.1).** Review `allowedPluginMarketplaces` for private-repository entries that have a credential and install automatically. They stopped needing a commit SHA, began to follow the newest version, and started to install after the update.
- [ ] **Plugins listed from other repositories (3P, v18.57950.1).** Read what each automatic marketplace lists. Plugins on github.com, gitlab.com, bitbucket.org or the marketplace's own host were now installed too. A pinned or `url` marketplace did this only for plugins whose `sha` holds a full commit SHA.
- [ ] **Firewall or proxy rules (3P, v18.57950.1).** A list exported earlier from the Setup window lacks the rows added for the built-in Microsoft 365 connector: `*.svc.ms` and your cloud's SharePoint domains, which supply file content. Export again and add them.
- [ ] **Commands that use saved logins (3P, v18.57950.2).** Where Claude Code's own settings enable the sandbox, sandboxed commands in the Code tab lost read access to saved SSH and cloud logins. If they need it, put `sandbox.credentials.preset` as `"none"` and `parentSettingsBehavior` as `"merge"` into Claude Code's managed settings.
- [ ] **Doubled backslashes on Windows (Code, v18.57950.2).** Bash commands began to keep a double backslash exactly as written. Go through saved commands and skills that doubled them.